A subtitling tool's agent fetches the full transcript of a ten-part documentary in one call, roughly 400,000 characters. The developer starts writing a proxy that would chop long responses into pieces before they reach the agent.

Claude Managed Agents (beta) handles this case automatically for tools from Model Context Protocol (MCP) servers, the external services an agent connects to. When an MCP tool output exceeds 100,000 characters (about 25,000 tokens), the platform writes it to a file in the sandbox. The agent's model, `claude-opus-5-6` in this app, receives a truncated preview together with the file path in place of the whole output, and it can read the full content from that file.

The transcript is far above the threshold, so it arrives as a preview plus a path. A 60,000-character episode summary stays below the limit and does not trigger the file step.